Treating each Claude API failure differently means writing a most-specific-first chain of catch clauses in the Python, TypeScript, Ruby, Java, C# and PHP SDKs. The Go SDK reaches the same goal another way, because all of its non-2xx responses share one type. Declare `var apierr *anthropic.Error`, extract the API error from `err` by calling `errors.As(err, &apierr)`, and write a `switch` on `apierr.StatusCode` with a case for each status that needs its own handling.